Jonas likes tidy cloud bills, so his on-demand Claude Code runners delete their VMs from the start script when they finish. To make that work he reused one identity for both the runners and the orchestrator, the machine that starts them.

A setup with the self-hosted Agent Proxy (public beta) calls for a different arrangement. The orchestrator needs an identity that sessions can't use, and since sessions can use the runners' identity, Jonas gives the orchestrator a separate one.

Self-deletion can stay, within a limit: each runner may delete only its own VM. Jonas checks whether his cloud can express that restriction. If it can, he scopes the delete right accordingly. If it can't be enforced, he takes the right away from the runners and deletes finished VMs from outside the runner instead.